Priya administers Claude for a logistics company. One integration has been asked for, and before approving or denying it she wants to know who asked. So far she has been polling team leads in chat.

The Anthropic TypeScript SDK answers this with a beta method that lists the requesters of a connector request. The request is identified by its directory connector ID, which goes in as the first argument, followed by an object of request parameters:

```ts
const requesters =
  await client.beta.organization.connectorRequests.requesters.list(
    directoryConnectorID,
    { ...params },
  );
```

Here `client` is the SDK client. The call sends GET /v1/organizations/connector_requests/{directory_connector_id}/requesters and returns a `BetaConnectorRequestRequestersPageCursor`. Priya uses the same directory connector ID afterwards with the beta `approve` or `deny` methods on `client.beta.organization.connectorRequests`.